Message threads cover six models in the Claude 4 series. Four are Opus models: `claude-opus-4-8`, `claude-opus-4-7`, `claude-opus-4-6` and `claude-opus-4-5-20251101`. The other two are `claude-sonnet-4-6` and `claude-haiku-4-5-20251001`. The feature is a Claude Messages API beta (header `message-threads-2026-08-12`) that stores a conversation on the server for a short time, so later turns send only their new messages.